Marek maintains a hobby game mod in the evenings. He types a question into the chat panel of the Claude Code VS Code extension, presses Enter, and nothing comes back. He tries rewording the prompt twice, and Claude stays silent with no error to explain it.

To look for a more detailed error, Marek can use the standalone Claude Code CLI, the version of Claude Code that runs in a terminal. He installs it, opens his terminal and starts it:

```
claude
```

Running `claude` there may show a fuller error than the silent chat panel did. Once he has looked for that error, the next step is to report the problem.